Well-established diagnostic criteria, clear clinical guidelines, and the availability of proven interventions with life-saving potential made one specialty a deliberate starting point for AI-assisted patient screening in Texas. That specialty was cardiology. It was the first area in which the University of Texas System and the healthcare AI company Qualified Health used their Claude-powered platform to find patients who qualify for evidence-based care, according to Anthropic's customer story.